**Q: Someone changed the settings on a Claude conversation. Does the Compliance API show that, and can I tell which project the chat was in?**

Yes. The activity feed at `GET /v1/compliance/activities` includes an activity type called `claude_chat_settings_updated`, which is written when a user updates the settings for a conversation. Its `claude_chat_id` field holds the conversation's tagged ID, a prefixed identifier that looks like "claude_chat_01HX...".

For the project, read `claude_project_id`. It gives the ID of the project that the chat belongs to, if there is one. The field is optional and may be null, so your parser should handle both a missing key and a null value. To fetch only these activities, filter by type:

```
GET /v1/compliance/activities?activity_types[]=claude_chat_settings_updated
```